**Keeping `marketplace.json` in sync with `plugin.json`**

`marketplace.json`, the marketplace manifest of `claude-for-legal`, repeats metadata that each first-party plugin also declares in its own `.claude-plugin/plugin.json`. The repository's convention is that `name`, `description` and `author` should match between the two files field for field. Changing a plugin's description in one of them therefore means changing it in the other as well. The convention is stated for first-party plugins.